**Q: We installed an EDR sensor inside Claude's virtual machine for our Claude Desktop fleet. Is there any telemetry that tells us whether the install worked?**

Yes. When your organization runs an EDR (endpoint detection and response) sensor in Claude's virtual machine, Claude Desktop reports the result of the sensor install to your OpenTelemetry collector. The report is tied to each start of the virtual machine, not to a one-time setup, so you get a fresh result on later starts as well. Look for the records on the `claude-desktop` stream. Keep in mind that they describe the install result as the VM reports it; they are not proof that the sensor is protecting the device.